Delegating coding work from the terminal with Claude Code, using Cowork, choosing among all available models and processing long documents in a 200k context window are all Pro plan benefits, and none is lost by choosing a plan for a group. The same goes for projects, knowledge bases, collaboration features, early access to new features and priority access when traffic is high. All of these carry over to the Claude Team plan, which contains everything in Pro.